"What do I actually install in this thing?" asks a developer at a commercial print shop. She is building a proofing assistant that checks packaging artwork crowded with fine print, and she has already decided that Claude Fable 5.1 will run as an agent with a container holding the raw artwork images. The container has the files and little else.

It should also have basic image-processing libraries. PIL and OpenCV are two examples of the kind to include, and they are examples rather than a closed list. They belong there because Claude Fable 5.1 handles complex visual inputs best by iterating: it analyzes an image, crops a part, and verifies visually what that part shows. The setup that yields the full benefit combines the agent, the raw images or videos in the container, and such libraries.